Two rules might grab some of the same entries from one wallet, and a staking company's accountant wants to know whether he will be forced to split or discard one.

He will not, at least not for overlap alone. Check 2 of the tres-rollup-review skill, in the TRES Finance plugin for Claude Code, looks for another Active or Pending rollup rule, or another candidate rule, on the same `internalAccountId` + `assetId` + `platform` + `balanceFactor` with intersecting dates and non-disjoint filters. Such a rule can claim some of the same sub-transactions. The check is informational, not a hard limit. The skill surfaces the overlap as a note giving the other rule's name and id and up to 3 example transaction hashes, and it never issues a DROP verdict or forces a split because of overlap alone.